**`ClaudeSDKClient` with subagent delegation (Python)**

`ClaudeSDKClient` from the Claude Agent SDK runs a main agent that can delegate when its `ClaudeAgentOptions` allow the `"Agent"` tool. The system prompt directs financial questions to the financial-analyst subagent, which is defined in `.claude/agents/financial-analyst.md` under the `cwd` directory. `agent.query()` sends the question, and `agent.receive_response()` yields the messages.

```python
from claude_agent_sdk import ClaudeAgentOptions, ClaudeSDKClient

MODEL = "claude-opus-5-5"
messages = []
async with ClaudeSDKClient(
    options=ClaudeAgentOptions(
        model=MODEL,
        allowed_tools=["Agent"],
        system_prompt="Delegate financial questions to the financial-analyst subagent. Do not try to answer these questions yourself.",
        cwd="chief_of_staff_agent",
        setting_sources=["project", "local"],
    )
) as agent:
    await agent.query("Should we hire 5 engineers? Analyze the financial impact.")
    async for msg in agent.receive_response():
        messages.append(msg)
```